What kind of content a pitch deck slide carries suggests how it is usually built. Charts backed by supporting data tables suit a financial summary, while comparison tables or matrices suit competitive analysis. A slide on sizing or TAM (total addressable market) combines metrics callouts, data tables and key takeaways, and one that defines the market pairs bulleted label boxes with commentary sections. These typical structures appear in the formatting standards of the Pitch Agent's pitch-deck skill, in the anthropics/financial-services repository.